**Q: I grouped our Claude costs by inference region and got a row where the region is null. I assumed every request was either US or global. What is that row?**

Not all cost has a region recorded. In the response of Anthropic's beta Get Cost By Dimension endpoint (`GET /v1/organizations/analytics/cost`), `group.inference_geo` is the inference region of the cost, with the named values `global` and `us`. It is null in two situations: when `inference_geo` isn't in `group_by[]`, and on grouped rows where the region is not set.

You grouped by it, so your row is the second kind. To look at that cost alone, filter with `inference_geos[]=not_available`, which matches exactly the rows whose region is unset.